To trim its responses, a campsite-reservation agent's executor gathers all tab changes from a multi-step turn and reports them only on the last answer, skipping any report that repeats an earlier one. Suppose Claude sent a click that opens a map page, followed by `list_tabs`.

Under the browser use tool (`browser_toolset_20260801`), batched calls each get a result, and the `browser_state` block (your report of open tabs and side effects) belongs on the result of the call during which the change occurred. The `tab_opened` entry therefore goes with the click.

Skipping repeats breaks the second call. A successful `new_tab`, `switch_tab`, `close_tab` or `list_tabs` result consists of exactly one `browser_state` block, from which the API writes Claude's text. Give each such result its own block, even when an earlier result in the same turn reported identical state.